**Q: I want users to search a library of tutorial videos along with their written descriptions. Can any embedding model handle video?**

Voyage AI's `voyage-multimodal-3.5` can. It is a multimodal embedding model that vectorizes interleaved text, images, and videos, meaning inputs in which those content types are mixed together. It is described as the first production-grade video embedding model.

The context length is 32,000 tokens. Vectors have 1024 dimensions by default, and 256, 512, and 2048 are also supported.

In the `voyageai` Python package, call this model with `multimodal_embed()`. The `embed()` method is for Voyage AI's text embedding models. Check the version number as well: video support is listed for `voyage-multimodal-3.5`, while the earlier `voyage-multimodal-3` is described as covering text and content-rich images.